**Stepping through states on an html-plan page**

Readers of an html-plan page can walk through a lifecycle by tapping its states. Each tap makes that state current, highlights its outgoing arrows, and presents a one-line description plus the matching screen along with the diagram. Authors supply those screens inside the `doc-machine` element, one `div` per state, identified by `data-state`:

```html
<div data-state="scheduled"><doc-mock …>…</doc-mock></div>
```

Content can also react to the selection, because `doc-machine` publishes its state the way an answer is published. For a machine called `msg`, `<div data-if="msg=failed">…</div>` is visible only while the state is `failed`.